**Q: When Claude hands back a draft, I check whether it's any good and move on. A colleague who took the AI Fluency course says I'm only doing a third of the evaluation. What does she mean?**

She is describing the Discern step of the Description-Discernment loop, taught in Claude Academy's "AI Fluency: Framework Foundations" course. Discerning means judging the quality of what you receive from Claude, and it has three parts:

- **Product Discernment** evaluates the output itself. This is the check you already make.
- **Process Discernment** assesses how Claude approached the task.
- **Performance Discernment** considers whether Claude's behavior is most helpful for what you need.

For a draft report, you would also look at whether Claude followed the method you asked for, and whether its way of engaging with you suited the work.